# Review: a plan for an unattended SSH session

A teammate wants Claude Code to run unattended on a build server through a Claude Desktop SSH session, and proposes this:

> I'll choose Auto mode so Claude never asks anything. I'll also set `permissions.denyInsteadOfPrompting` to `true` in `~/.claude/settings.json` on my laptop, after the session starts, and leave it there for good. Then I'll quit Desktop. Our organization limits the folders that sessions may use.

**Auto mode reduces questions without ending them.** Claude can pause to ask something in any permission mode. Auto mode is still a sound choice for allowing more steps, and allow rules in the remote machine's `~/.claude/settings.json` are another way to do that.

**The key is in the wrong file at the wrong time.** `permissions.denyInsteadOfPrompting` makes Claude Code deny steps that need your approval instead of stopping to ask. It belongs in `~/.claude/settings.json` on the remote machine, and it must be set before the session starts. It can be combined with Auto mode or allow rules.

**Check the version.** The key requires Claude Code v2.1.319 or later on the remote machine.

**Don't leave it in place.** For as long as the key stays, Claude Code goes on denying steps that need approval and omits its question and plan tools. Remove it on return.

**Quitting Desktop conflicts with the folder policy.** When an organization restricts the folders that sessions may use, Claude can fail to edit or read files unless Desktop is connected. Keep Desktop connected for this task.